Olek is about to submit a change that alters how an existing behavior works. He suspects that some teams who touch nothing on their end would see their automation act differently once his change ships, and he wants to know how to flag it.

He is contributing to Claude Code Action, Anthropic's Claude Code action for GitHub pull requests and issues. Its contributing guide says to add the `breaking-change` label to a pull request if a workflow that works today could fail or behave differently after upgrading, with no change on the workflow's side. The test is "could", so a possible failure or a possible difference in behavior is enough.

The guide gives the reason: workflows on `@v1` get each release straight away, so the label is their only warning. Olek's change fits the description, and he adds `breaking-change` to his pull request.